**Can I point a coding agent at our repo on Friday, let it run the whole preserved-thinking migration for Claude Fable 5.2 unattended, and review the result Monday?**

Not end to end, because the workflow is interactive by design. Preserved thinking means that the Claude API checks each replayed `thinking` block against the conversation that produced it, and the migration proves breaks and fixes with the API's own responses. That takes three inputs that need you, as the harness's owner, to take part or approve: a capture of real request bodies, a test slice, and every live replay against the API. For example, `drop_block_probe.py` replays a captured conversation and needs credentials for its live modes. Plan to be reachable while the agent works.